Does an integration that reads security posture data need a particular member to have **Can view** or **Can manage** on the Security posture page in claude.ai? It does not. Those custom role settings, like Owner-level roles, control what people can do on the page headed **Security Center**. No member's access to that page is checked when a call is answered by the Compliance API.